# Decision Guide: Availability, Scheduled Event or Schedule Scope in Zoom Scheduler

Zoom Scheduler's API has three groups of five endpoints each: availability, scheduled events and schedules. The granular OAuth scope for a call, meaning the permission string listed for its endpoint, depends on the group and the operation. The values below come from `granular-scopes.md` in the Zoom plugin for Claude.

| Operation | Availability | Scheduled events | Schedules |
|---|---|---|---|
| Get | `scheduler:read:availability` | `scheduler:read:scheduled_event` | `scheduler:read:get_schedule` |
| List | `scheduler:read:list_availability` | `scheduler:read:list_scheduled_events` | `scheduler:read:list_schedule` |
| Insert | `scheduler:write:availability` | Not listed | `scheduler:write:insert_schedule` |
| Patch | `scheduler:update:availability` | `scheduler:update:scheduled_event` | `scheduler:update:patch_schedule` |
| Delete | `scheduler:delete:availability` | `scheduler:delete:scheduled_event` | `scheduler:delete:delete_schedule` |

**If the call concerns availability,** keep the resource name `availability` and change only the action, except for listing, where the resource becomes `list_availability`.

**If the call concerns a scheduled event,** use `scheduled_event` for get, patch and delete, and `list_scheduled_events` for the list. No insert endpoint appears in this group. Its fifth endpoint is "Get scheduled event attendee", which uses `scheduler:read:scheduled_event_attendee`.

**If the call concerns a schedule,** expect the operation to be repeated in the resource name, as in `patch_schedule` or `delete_schedule`.

**If the call reads data,** pick between two scopes, because get and list have different read scopes in all three groups. Insert corresponds to the `write` action and patch to `update`.

Every one of these fifteen scopes also has an `:admin` variant, for example `scheduler:delete:availability:admin`.